**Label a project on day one**

Usage that happens before a claude.ai project receives a tag isn't counted under that tag in Claude Enterprise reports, which makes the time before work starts the right time to label a project. Send the project ID, the name of each tag key (the category, such as `team`) and its value. The Python SDK method for this beta Admin API request is `projects.tags.update`:

```python
import anthropic

client = anthropic.Anthropic()

result = client.beta.organization.apps.projects.tags.update(
    "claude_proj_01KGp4eZNug9ri4kE35RSppq",
    tags={"cost_code": "CC-2075", "team": "people"},
)

for key, value in result.tags.items():
    print(f"{key}: {value}")
```